**Q: Switched models halfway through a threaded conversation and got a 400 `thread_fingerprint_mismatch`. What now?**

That error comes from message threads, the beta feature of the Claude Messages API that stores a conversation on the server between requests. `model` is one of a thread's fixed fields, like `thinking` and `tool_choice`, and fixed fields can't take a new value partway through. The error names the fields that changed, so read it to see what differed.

The existing thread can't adopt the new setting. Start another one: send the full conversation from your own copy in a request with `"thread": {"type": "create"}`, including `system`, `tools` and the new `model`. Then continue from that response's `id`, keeping the new value on every later request.